telnyx-messaging is a skill in the Telnyx AI plugin, listed in the Claude marketplace on claude.com. The listing describes it as an offline Telnyx diagnostic for SMS and MMS delivery evidence, covering both text and multimedia messages. The scenario it addresses is stated in one sentence: "The application counted an accepted message as delivered."